An agency account manager named Tomás handles X advertising for several clients, and he wants to know which separate jobs a Claude plugin can take on before he recommends it to his team. The X Ads - Automations.app plugin on the Claude marketplace names its skills individually. Six of its 12 read-only skills are `x-ads-attribution`, `x-ads-audience-review`, `x-ads-budget-pacing`, `x-ads-campaign-plan`, `x-ads-conversion-qa` and `x-ads-creative-brief`. Each one matches a task Tomás already does: reconciling credited conversions against site or CRM results, reviewing targeting, projecting spend, tying a campaign to a measurable result, checking conversion events and drafting ad hooks. He can match these names against his team's weekly work.